**Q: Reading a Python timeout handler for Claude's bash tool, I see `os.killpg` where I expected a plain kill. What does the "pg" buy me?**

It stands for process group, and the group here is the shell plus every process the command started. In a Claude API bash tool integration, the session starts bash with `start_new_session=True`, which gives it its own group. When a command exceeds its deadline, the handler runs:

```python
import os
import signal

# session.process is the Popen object for the long-lived bash process
os.killpg(session.process.pid, signal.SIGKILL)
session.restart()
```

The first call stops the hung command and everything it launched, along with the shell itself. Because the shell is now gone, `session.restart()` comes immediately afterward and replaces it with a new session that can take Claude's next command.